**Worked example: a returns analysis following Anthropic's lbo-model skill**

Take a hypothetical leveraged buyout (LBO) with an investment of $100, total proceeds of $250 and a base entry multiple of 10.0x. The lbo-model skill in Anthropic's financial-services GitHub repository tells Claude how to lay out, format and test the returns in Excel.

**Signs.** Investment is negative and proceeds are positive, so the cash flow row carries -100 and +250.

**Choice of function.** To compute the internal rate of return with XIRR, the cash flows need corresponding dates. With IRR, they should sit in consecutive periods.

**MOIC.** The skill defines it as Total Proceeds / Total Investment, which here is 250 / 100 = 2.5.

**Formats.** The standards are:

```
Currency               $#,##0;($#,##0);"-"  or  $#,##0.0  (depending on template)
Percentages            0.0%
Multiples              0.0"x"
MOIC/detailed ratios   0.00"x"
```

MOIC takes two decimals for precision and therefore displays as 2.50x, while the entry multiple takes one decimal and displays as 10.0x. Every numeric cell is right-aligned.

**Sensitivity check.** A table that varies the assumptions should be 5×5 or 7×7, because an odd size guarantees a true center cell; 4×4 and 6×6 are ruled out. In a 5×5 grid the entry multiple axis is symmetric around the base assumption: 8.0x, 9.0x, 10.0x, 11.0x, 12.0x. The other axis is likewise centered on its own base value. The center cell is the base case, shown in bold on medium-blue `#BDD7EE`. For a MOIC table in this example it must read 2.50x, the same as the model's own output, and that agreement proves the table is wired correctly.